**Q: What will developers see in Claude Code if I leave Entra ID sign-in flow blank?**

They get the same steps as with `device-code`. When your organization uses in-app Entra ID sign-in from the Enterprise Admin Console and **Entra ID sign-in flow** is `device-code` or empty, the sign-in goes in this order:

1. Claude Code shows `Enter this code on the page` with a code.
2. The developer enters that code on Microsoft's page in the browser.
3. Claude Code shows `Continue as` with the account that signed in, and asks the developer to confirm it.

Microsoft's token doesn't always name the account. In that case, Claude Code asks `Did your browser just confirm that you approved this sign-in?` in place of showing an account. Nothing is saved until the developer confirms.